While wiring a shopping agent to your services by hand, you may need to work out how identity and credentials are handled or how the cart is handed off to your checkout. Flows that are ordered and products that have options raise questions of their own. Claude for commerce, Anthropic's open-source blueprint for shopping and merchant agents, walks through all four subjects in the backend guide in its repository at https://github.com/anthropics/commerce-agents.